**Q: What are the order statuses in the inventory-planner skill, and what are the cutoffs?**

There are five. The inventory-planner skill in Anthropic's small-business plugin assigns them by days of cover, the number of days that stock on hand and on order will last. Lead time is the wait for an order to land, and the buffer is a safety margin added to it.

| Days of cover | Status | Meaning |
|---|---|---|
| Below lead time | Too late | Ordering now shortens the stockout gap but does not close it |
| Below lead time + buffer | Order now | This is the week to order |
| Under 45 days | Order soon | Put it on the next cycle |
| 45–120 days | Fine | No action |
| Over 120 days | Overstock | Not a reorder; see the slow-mover list |